**I remember Claude Code tracking its to-do list with `TodoWrite`. Now I see `TaskCreate` calls. What changed, and can I go back?**

`TodoWrite` is now the legacy option. In sessions that have task-tracking tools, Claude Code's default is a set of four Task tools: `TaskCreate`, `TaskUpdate`, `TaskGet`, and `TaskList`. The environment variable `CLAUDE_CODE_ENABLE_TASKS` chooses between the two styles, and a value of `0` brings `TodoWrite` back in place of the Task tools:

```bash
export CLAUDE_CODE_ENABLE_TASKS=0
claude
```

This variable picks which tools you get, not whether a session gets any. Claude Code provides task tracking by default only on certain models, and `CLAUDE_CODE_ENABLE_TODO_TOOLS=1` (v2.1.233 or later) extends it to every model.